A developer at a pet-insurance company has built a Claude-based claim summarizer that works well on English vet reports. Reports now arrive from clinics in Spain, Germany and Indonesia, and she has no labeled examples in those languages to put in the prompt. She wonders whether she must first collect sample summaries for each one.

Multilingual support on Claude Platform is a stable capability, not a beta. Claude handles tasks across many languages, and its performance in other languages stays strong relative to its performance in English. It is particularly strong on zero-shot tasks, meaning tasks given with instructions alone and no worked examples. She can therefore begin by sending the Spanish, German and Indonesian reports with plain instructions. Because performance varies by language, she should test the summaries in each language that the clinics use.